A Ruby script that must process every member of an Anthropic organization cannot rely on `.data`, because that holds just one page of the Claude Admin API's member list. The Ruby SDK has a separate method that continues through the remaining pages automatically. It is named `.auto_paging_each`, and it is called on the result of `users.list`:

```ruby
client.beta.organization.users.list(limit: 10).auto_paging_each do |user|
  # ...
end
```